A nonprofit charges its Claude spending to grants. The developer of its bookkeeping tool wants to find usage that nobody labeled with a grant, and has been subtracting labeled totals from the overall total.

The Usage and Cost Analytics API can select that usage directly through project tag filters (beta, header `analytics-usage-cost-2026-08-24`). A project tag pairs a key, here `grant`, with a value. An empty entry filters for usage that has no value for the tag:

```
tags[claude_project][grant][]=
```

With the SDK or the `ant` CLI, the equivalent is an empty string as the value:

```json
{"claude_project": {"grant": [""]}}
```

A mistyped key can mislead here. When a filter names a key that the organization hasn't created, an empty entry matches all usage, and a value matches nothing. If the unlabeled total equals the whole total, a typo such as `grnat` is worth ruling out.